A café owner with three locations has analyzed which menu items to drop. The last person he asked for feedback said only that it could be stronger, which gave him nothing to act on.

The validate-data skill in Anthropic's Data Analyst plugin tells Claude to make its improvement suggestions specific and actionable. It names four kinds: additional analyses that would strengthen the conclusions, caveats or limitations that should be noted, better visualizations or framings for key points, and missing context that stakeholders would want.

He submits his menu analysis through `/validate-data`. The suggestions appear in a numbered part of the report, and the template pairs each improvement with the reason it matters:

```
### Suggested Improvements
1. [Improvement and why it matters]
2. ...
```